Batch processing on the Claude API delivers results asynchronously within 24 hours. That window is an expiry and is not an SLA (service-level agreement), so it should not be read as a delivery commitment. User-facing work should stay synchronous for this reason, and batches are best kept for unattended jobs such as evaluation runs, backfills and scheduled tasks.